**Who can buy seats and who can reassign them on a Claude Team plan**

When a Claude Team organization needs additional seats, or someone has to look at Organization settings > Billing, the person doing it must be an Owner or a Primary Owner. When the need is only to give an existing member a different seat type (Standard or Premium), anyone with the Admin role or higher can handle it from Organization settings > Members.